**We already juggle a pile of tools for deploys, databases, and monitoring. Does Claude Code add yet another interface on top of all that?**

Anthropic says it is meant to do the opposite. Its product page states that Claude Code connects with the command line tools that power development, and it names four categories: deployment, databases, monitoring, and version control. In Anthropic's words, "Rather than adding another interface to juggle, it enhances your existing stack." Claude Code runs in the terminal, the same place those tools are used, and it can use command line tools such as Git to extend its own capabilities.